Three kinds of session on a member's own computer can be brought under a Claude Enterprise organization's Business Associate Agreement (BAA) through the HIPAA configuration setting: Cowork in Claude Desktop, Claude Code in Claude Desktop's Code tab, and Claude Code in the terminal. Anthropic groups these under the name "local mode." Running on the member's machine is not enough to qualify, since the Claude Code extensions for VS Code and JetBrains run there too and are not part of local mode.